**Q: When I launch the clinical-trial-protocol-skill, it should greet me and wait for my go-ahead before it runs anything, right?**

That's right. The clinical-trial-protocol-skill in Anthropic's life-sciences repository has an orchestrator, the main instruction file that directs its steps, and that file tells Claude to follow what it calls a "SIMPLE START" approach. Claude displays the welcome message first. Next it asks you to confirm that you are ready to proceed and waits for a yes or no. Once you have confirmed, Claude goes directly into the full workflow logic and automatically runs the subskills, the individual step files, one after another. The orchestrator marks these execution-control instructions as critical and places them at the top of the file, to be read first.